Marisol runs research at a small housing nonprofit with three staff members. Her interviews give her rich stories, but she can only manage a dozen or so per project, and she wants to know whether a small team has ever widened open-ended research without hiring.

Anthropic's customer case study on Pacific Community Ventures (PCV), a mission-driven community lender, reports such a change. With Claude, PCV's team works at 10x or more its old scale across its qualitative research. One example is a nationwide worker voice survey that reached close to 300 workers, compared with a 12-person focus group the same team ran over several weeks two years earlier. PCV gathers answers through AIKKA, its smartphone voice survey tool: clients who opt in speak their responses, an engine transcribes them, and Claude Opus, called through the API, tags each one for sentiment, emotion and theme.